Advice against bidding is not the same as a ruling, so an estimator using the claude-for-manufacturing plugin can still have a job quoted when the intake form reads `recommendation: no_bid`; quoting goes ahead on the estimator's word. Where the form reads `recommendation: partial`, the advice is read line by line from `line_recommendation`, and every line whose decision is something other than `declined` is quoted. The plugin's intake form contract assigns both behaviors to the `quote-build` skill.